**Sizing a report window: how much time each bucket width covers**

A request to `/v1/organizations/usage_report/messages` sums token usage into fixed intervals called buckets, and the `bucket_width` query parameter picks the interval. This endpoint is the usage half of the legacy Usage and Cost API for Claude Console organizations. New integrations should use the Usage and Cost Analytics API, which is in beta.

Multiplying bucket counts by their length shows how far each setting reaches:

| `bucket_width` | Default | Default span | Maximum | Maximum span |
| --- | --- | --- | --- | --- |
| `1m` | 60 | one hour | 1,440 | 24 hours |
| `1h` | 24 | one day | 168 | seven days |
| `1d` | 7 | one week | 31 | 31 days |

Those spans match the job each width is meant for. One-minute buckets serve minute-level analysis, hourly buckets reveal daily patterns, and daily buckets feed weekly or monthly reports. Every default sits below its maximum, so the two numbers should be kept apart when planning a window.

The simplest starter request lines up with the daily default: seven days at `1d` is seven buckets.

```bash
curl "https://api.anthropic.com/v1/organizations/usage_report/messages?\
starting_at=2025-01-08T00:00:00Z&\
ending_at=2025-01-15T00:00:00Z&\
bucket_width=1d" \
  -H "anthropic-version: 2026-10-21" \
  -H "x-api-key: $ANTHROPIC_ADMIN_KEY"
```

The same week at `1h` comes to 168 buckets, which equals the hourly ceiling and is seven times the hourly default. At `1m` it comes to 10,080 buckets, far past the ceiling of 1,440. Large results are paginated: while `has_more` is `true`, send the `next_page` value as the `page` parameter of the next request.

Calls need Admin API credentials, and keys scoped to a single workspace don't work.